**Merging two plugins that both have a `review` command**

*We're combining two internal plugins into one upload. Each has a command called `review`, and there's overlap in skills and agents too. What has to be renamed?*

The Claude Enterprise Plugins API refuses an upload in which two skills share a name, and the same holds for two commands or two agents. Duplicate skill names have to change.

Commands and agents have another way out. One that sits in a subfolder of `commands/` or `agents/` has the subfolder in its name, so placing the two `review` commands in differently named subfolders separates them. The exception is a file or subfolder that the manifest names directly. There the subfolder is not added to the name, so check for clashes if your `plugin.json` lists them.